`UpdateSkill` is the IAM action on Claude Platform on AWS that authorizes changes to a skill's versions. It covers creating a version with `POST /v1/skills/{id}/versions` and deleting one with `DELETE /v1/skills/{id}/versions/{version}`. A deny on `aws-external-anthropic:Create*` leaves version creation allowed, and a deny on `aws-external-anthropic:Delete*` leaves version deletion allowed. Closing all write routes under `/v1/skills` takes a deny on `UpdateSkill` together with `CreateSkill` and `DeleteSkill`.